The IT director of a group of physical therapy clinics wants staff to use Claude Fable 5 on work that includes patient information, and she needs to know which setups stay inside the Business Associate Agreement (BAA) that the group signed with Anthropic. Claude Fable 5 is a Covered Model, meaning that it requires 30-day data retention. Three routes reach Covered Models under the BAA:

1. The HIPAA-ready API, for the clinics' own applications.
2. Chat on a HIPAA-ready Claude Enterprise plan.
3. Claude Code (local mode) and Cowork (local mode) on a HIPAA-ready Enterprise plan, provided that the HIPAA configuration is applied to both products and Claude Code doesn't use zero data retention (ZDR).

She can map each team to one of these: developers building software to the first, front-office staff to the second, and Claude Code or Cowork users to the third.